**Can I deploy `inferenceIdpOidc` to every machine that runs Claude Code?**

*One config for the whole fleet would be simplest, including build boxes and a few laptops on older releases.*

Two groups need different settings. `inferenceIdpOidc` turns on company-account sign-in to an LLM gateway, which needs a person to sign in. Leave it off CI runners, self-hosted runners, and any other machine where nobody can do that, and give CI runners a credential instead. The second group is machines running a Claude Code version older than v2.1.347. Those releases ignore `inferenceIdpOidc`, so don't take away what they authenticate with today. Let them keep that credential, for example an `apiKeyHelper` command that fetches a gateway key, until they update.